**Q: I created a deployment for my agent earlier and now I want to look it up again. Which call gets just that one?**

Use the Get Deployment endpoint, which is part of the Managed Agents beta in the Claude API. It retrieves a single deployment, meaning one configured instance of an agent. The method is GET, and the deployment's ID goes at the end of the path:

```
GET /v1/deployments/{deployment_id}
```

With a real ID filled in, the request line looks like this:

```
GET /v1/deployments/depl_011CZkZcDH3vPqd7xnEfwTai
```

Anthropic's sample requests for this call include the beta header `anthropic-beta: managed-agents-2026-04-01`. A successful 200 response carries the deployment as JSON, including details such as its name, status, agent and schedule.